A solo developer is about to run the first scored test of a Claude-powered flashcard generator and has no convention for where the output should go. She also expects to compare later prompt versions with this run.

For a fresh eval of a Claude app, the default output directory is:

```
.claude/hillclimb/<flow>/baseline/
```

Here `<flow>` stands for the app flow under evaluation. If she later runs the hillclimb loop, it adds `v1/`, `v2/` and further siblings under the same parent, next to `baseline/`.

This layout is only the default for starting from nothing. A team that already has a results layout it likes can keep it. The requirement is that each case carries the full transcript, `usage`, cost and grade, all from the same model call.